A penetration tester installs a code-scanning add-on for her coding assistant and, out of habit, reads through its files. One of its scripts looks exploitable. She wonders whether the maintainers want to hear about flaws in a tool that exists to find flaws.

They do. The add-on is the Claude Security plugin for Claude Code, kept at `plugins/claude-security` in the `anthropics/claude-plugins-official` GitHub repository. It puts a team of agents to work as security researchers on a codebase. Its `SECURITY.md` opens by saying: "This plugin is a security tool, so it is held to the standard it applies to other people's code. If you find a vulnerability in the plugin itself, report it." The report goes privately through Anthropic's responsible disclosure program, not into a public GitHub issue.